`cma-dispatcher`, the program that gives Claude Managed Agents sessions their sandbox pods on Kubernetes, is built with the Go toolchain from the `sandboxes` directory of the anthropic-cli repository. The build writes the binary to `bin/cma-dispatcher`, and the tests run from the same directory:

```sh
cd sandboxes
go build -o bin/cma-dispatcher ./dispatcher/cmd/cma-dispatcher
go test ./...
```